Hannah is a solo mobile developer who just connected Claude Code to Amazon Bedrock and left the model choice alone. Her requests keep failing, and when she looks at her AWS account she finds it has no quota for the model Claude Code picks by default.

On Amazon Bedrock, an account with no pinned model and no quota for the default model can see its Claude Code requests fail. The failures can continue until one of two things changes. Hannah can raise the quota for the default model, or she can pin a model version. Pinning means setting an `ANTHROPIC_DEFAULT_*_MODEL` environment variable to a specific Amazon Bedrock model ID, for example:

```bash
export ANTHROPIC_DEFAULT_OPUS_MODEL='us.anthropic.claude-opus-4-8'
```

That ID uses the `us.` cross-region inference profile prefix, which she adjusts if she uses a different region prefix.